**Q: New to this. What do people mean by "prompt chaining," and when would I use it?**

Prompt chaining means breaking one task into a series of smaller subtasks that run in order, with every step working from the results produced before it. That is how the Claude Cookbook notebook "Basic workflows," published by Anthropic in December 2024, defines the pattern.

It suits work that has natural stages. The notebook's Python demonstration is structured data extraction and formatting: a plain-text quarterly report goes through a sequence of prompts that pull out the numbers, convert them, sort them and lay them out as a markdown table. Like the notebook's other patterns, chaining spends cost or latency for possibly better results, and the sample code is for learning rather than production.